A language-tutoring app sends each student message to Claude Opus 5.5. Partway through one chat, Claude Opus 5.5 declines a message, and the app gets its answer from Claude Opus 5 instead. The developer now has to pick a model for the student's next message, and their first instinct is to switch straight back to Claude Opus 5.5.

On Claude Platform, the guidance is to leave later turns with the model that answered. Here that is `claude-opus-5`, the fallback model, meaning the model that took over the refused request. The student's follow-up messages should go there too.

Two ways of falling back already take care of this. Server-side fallback keeps the conversation in place through sticky routing, and client-side fallback does so through its fallback state. An app that writes its own retry keeps sending `claude-opus-5` in the `model` field, using that model's ID on its platform.